**Q: Which events trigger the release-versus-hook ordering on a Claude Code self-hosted runner? Only idle timeout?**

More than that. From v2.1.236, the runner finishes the `post-session` hook before releasing a session that is idle or timed out at startup, and releases first when the session is waiting on a user prompt. This ordering holds whenever the runner releases a session: at the idle timeout, at the `--retire-at` time, and, on v2.1.260 or later, when a session reaches its `--kill-session-after-min` limit.

Shutdown is handled separately. During a `SIGTERM` drain, the runner holds the session lease until the hook finishes. All of this concerns self-hosted environments, which are in public beta on Team and Enterprise plans.